**Q: Our model gateway is strict about what it forwards. Which settings help if it starts refusing requests after we take self-hosted Claude Managed Agents from 0.16.0 to 0.20.0?**

Two settings cover two kinds of refusal.

**Compaction requests** (upgrades from 0.17.0 or earlier): If a model gateway, proxy, or inference provider refuses them, long sessions fail. List each model ID under `compaction.summary_triggers` with a token count equal to 60% of that model's context window.

**Large outputs** (upgrades from 0.16.0 or earlier): If a model gateway or Amazon Bedrock refuses or throttles requests for 128,000 output tokens on `claude-opus-4-6` or `claude-opus-4-7`, set this for those models under `models.settings`:

```yaml
max_tokens: 64000
```

Each setting is needed only when its refusal applies to your setup.